**Four mistaken beliefs about Claude Tag domain entries**

Domain entries are the parts of a Bundle that allow or block requests to hosts. The corrections below apply to the Claude Tag API, which is in beta (`experimental-claude-tag-2026-10-21`) and limited to Claude Enterprise organizations.

**"Listing the hosts in another order makes a new entry."** It doesn't. Two entries in one Bundle are duplicates when they share `match` (`Match` in C# and Go, `request_match` in Rust) and `action` (`Action` in C# and Go). The order of the lists in `match` is ignored, and the request fails with `domain_already_exists`.

**"`domain_already_exists` always means the work is done."** That holds only after an add, where the existing entry has the same effect as the one you sent. After an update, your entry wasn't changed and still allows or blocks what it did before. Delete it if the existing entry replaces it.

**"A Bundle at its domain limit can't cover another host."** `domain_limit_exceeded` refuses a new entry, but the host can join an existing entry whose action, ports, methods, and paths are the ones you want. Deleting an entry first is the other way out.

**"An allow entry can be added for any blocked host."** The API refuses to allow a host that the organization blocks with an entry the API can't change, such as a read-only entry or an entry in a Bundle outside the API's control. The code is `credential_host_restricted`. Drop the host from the request or change the block entry in claude.ai. If the block entry isn't listed there, ask your Anthropic account team.